Every MCP tunnel on Claude Platform (research preview) is owned by a single workspace, which is why creating one includes a choice in the Claude Console's sidebar workspace picker. After opening `platform.claude.com/workspaces/default/resources/mcp-tunnels` and picking the workspace, a developer clicks **New tunnel** and enters a name. A developer following the quickstart's manual credential provisioning does not turn on the option labeled **Set up programmatic access**.